# Three places to run Claude for Legal, compared

The GitHub repository anthropics/claude-for-legal can be used from Claude Cowork, from Claude Code, or through Claude Managed Agents. The routes differ in how installation happens and what gets installed.

| | Claude Cowork | Claude Code | Claude Managed Agents |
|---|---|---|---|
| Method | Menus in the app | Slash commands | A shell script |
| What is installed | Plugins | Plugins | Five scheduled agents |
| Starting point | The Cowork tab | `/plugin marketplace add` | Exporting `ANTHROPIC_API_KEY` |

**Cowork** needs no typed install commands. From the Cowork tab, a user clicks Customize in the left sidebar and then Browse plugins to choose what to install. The alternative is uploading a custom plugin file, which is any plugin directory zipped up. Once installed, skills fire automatically when relevant, typing `/` reaches the slash commands, and scheduled agents follow the cadence set in their frontmatter.

**Claude Code** first registers the marketplace by absolute path or GitHub URL, then installs plugins by name. After a restart of Claude Code, each installed plugin needs its setup interview, and `/plugin update` handles updates.

```bash
/plugin marketplace add <path-to-this-repo>
/plugin install commercial-legal@claude-for-legal
# restart Claude Code
/commercial-legal:cold-start-interview
```

**Managed Agents** serves the scheduled agents, deployed behind the team's own orchestrator. The script takes one slug per agent: `reg-monitor` for the regulatory feed monitor, `renewal-watcher`, `docket-watcher`, `diligence-grid` or `launch-radar`.

```bash
export ANTHROPIC_API_KEY=sk-ant-...
scripts/deploy-managed-agent.sh renewal-watcher
```

Each Managed Agents template references the same system prompt and skills as its plugin counterpart, so the choice concerns where the work runs.